Collecting enough yes votes early does not close an MCP (Model Context Protocol) proposal vote, and a tally still in progress when the review window ends accepts nothing: that vote moves to the next window. Likewise, an author who materially changes the text mid-vote sends the proposal back to review. All three behaviors come from the seven-day voting period in SEP-3398 (accepted 2026-10-14), which can be cut short only for emergency votes during hard freeze, the last month before a specification release.